A backend developer at a publishing house is designing a database table to mirror the manuscripts his team has uploaded to the Claude API. He needs to know which columns will always have a value and how wide to make them.

Each item in the `data` array from the Claude API's List Files endpoint (`GET /v1/files`) is a FileMetadata object. Its standard fields are `type` (always `"file"`), `id`, `created_at` (an RFC 3339 datetime of creation), `filename` (the upload's original name, 1 to 500 characters), `mime_type` (1 to 255 characters) and `size_bytes` (minimum 0). Two more fields, `downloadable` and `expires_at`, are optional, and `expires_at` may also be null.

```json
{
  "id": "file_011CNha8iCJcU1wXNR6q4V8w",
  "created_at": "2025-04-15T18:37:24.100435Z",
  "filename": "document.pdf",
  "mime_type": "application/pdf",
  "size_bytes": 102400,
  "type": "file",
  "downloadable": false,
  "expires_at": "2025-05-15T18:37:24.100435Z"
}
```

The ID column needs flexibility, since the format and length of IDs may change over time.